`client.join()` is the call that enters a meeting in the Zoom Meeting SDK's Component View, the web mode that embeds a meeting in a DOM element. The quick start in the Zoom plugin's Embed Meetings guide passes it four values: `sdkKey`, `signature`, `meetingNumber` and `userName`. The guide's fuller setup example keeps those four and adds two more, `password` and `userEmail`.

```javascript
client.join({
  sdkKey: 'YOUR_SDK_KEY',
  signature: 'YOUR_SIGNATURE',
  meetingNumber: 'MEETING_NUMBER',
  userName: 'User Name',
});
```